**`input_transformations` paths count every message**

`input_transformations` is the array in a Claude API response that lists thinking blocks dropped under the beta setting `"drop_block"` (header `thinking-binding-controls-2026-08-01`). The `path` on each entry counts every message separately. The 400 error "The block is bound to a different conversation" counts differently: it treats a `role: "system"` message, or a message with the same role as the one before it, as part of that previous message. The position in the error can therefore be lower than the index in your array. This affects models with preserved thinking, such as `claude-fable-5-2`.